`sort=spend_desc` is a query option on the Claude apps gateway admin endpoint `GET /v1/organizations/spend_limits/effective`, which reports each principal's resolved cap and period-to-date spend. It puts the top spenders at the start of the list. The option has one requirement: the request must carry exactly one `period[]` value, chosen from `daily`, `weekly`, or `monthly`.

```
GET /v1/organizations/spend_limits/effective?period[]=monthly&sort=spend_desc
```